Up to 5 matching tools come back by default when a Claude 4.5 or later model searches a tool catalog through the Claude API, and Claude can change that number by including a `limit` in its search input. Matches arrive as `tool_reference` blocks, which the API turns into complete definitions automatically, with no expansion step in the application. Claude then chooses among what it found and makes its calls. This search, expand and call sequence is how the tool search tool operates.